Project instructions in Claude are used by each chat started in that project. For a marketing brand project, this wording works as a starting point, with details changed to match the team:

"Treat the brand guidelines as rules and use approved lines word for word. Take quotes, figures, and customer names only from the files in this project, and tell me when they don't have what a piece needs. Anything in a file marked DRAFT or EMBARGOED stays out of copy until I say it is public. Do not post or send anything."